**Q: We've run ActiveCampaign for years. If I connect it to Claude, I assume I can look back at how earlier sends went and then make the next round of changes in the account itself. Is that how it works?**

Yes, that matches the workflow described in the ActiveCampaign connector's listing in the Claude marketplace. The listing puts it this way: "Review past campaigns and customer activity to plan your next move, then build and revise the work directly in your account." The order is review first, using earlier campaigns and what customers have done, then planning, then building. According to the listing, the building and any later revisions happen directly in your ActiveCampaign account.